**Decision guide: what to change when a Claude Skill underperforms**

A Skill has a name, a description that says when it should activate, and instructions that say how to execute. Anthropic's November 19, 2025 article on creating Skills advises testing triggering and execution separately, and the fix depends on which one is failing.

**Does the skill fail to activate?** Broaden its description and add use cases.

**Does it activate but return inconsistent results?** Work on the instructions. Make them more specific and include validation steps.

**Is it unclear whether a change helped?** Anthropic recommends a test case library. It should hold normal usage, edge cases and requests that fall outside the skill's scope.

**Is the scope in doubt?** Single-purpose skills are the recommended target. Compare yours with Anthropic's examples: "Content marketing helper" covers too much, and "Add meta descriptions" covers too little. "SEO optimization for blog posts" sits between them, narrow enough to support specific instructions and wide enough to be reused.

**Do other people depend on the skill?** Anthropic suggests keeping skill specifications in a shared document repository at any team size, and the amount of process depends on the team.

- A smaller team can rely on a template of name, description, instructions and version info.
- A medium to large team should have a governance process. Each domain (finance, legal, marketing) has a designated skill owner, and a central wiki or shared drive serves as the library. Every skill comes with usage examples and common troubleshooting, and changes are versioned and written into a changelog.

**Has the skill gone out of date?** In that governance process for medium to large teams, quarterly reviews are the occasion to update or retire outdated skills.